An IT manager at a publishing house learns that her LLM gateway won't be able to return the model provider's safety decisions before February 16, 2027. She wants Claude Desktop to stop asking for something that will never arrive.

That date is when Claude Code's built-in safety check ends, and Auto mode then relies on the provider's review of Claude's actions. The setting she needs is **Allow Auto mode**. With `autoModeEnabled` set to `false`, Claude Desktop removes Auto mode from both tabs.

After the built-in check ends, on Claude Desktop 19.9903.1 or later, Code sessions don't send review requests once each user quits and reopens the app. The Claude tab needs one more step: its sessions stop sending the requests only if **Server-side Auto mode checks** is also off. To cover both tabs, she sets `autoModeEnabled` and `inferenceGatewayAutoModeServerChecks` to `false`.